**I added `"minimum": 1` to an integer in my strict tool and now Claude's Messages API gives me a 400. What did I break?**

As of October 2026, strict tool use (`strict: true`) doesn't support bounds. A request whose schema uses `minimum`, `maximum`, `minLength` or `maxLength` returns a 400 error, so those four keywords have to stay out of a strict tool's `input_schema`.

Handle the bound in two other places. Enforce it in a validator function in your own code, such as Pydantic's `@field_validator` in Python. Then state it in words in the field's description, for example that the value must be at least 1.